`block_binding` does not have to be stripped when a route moves a conversation between Claude models. This object inside `thinking`, valid under the Claude Messages API beta header `thinking-binding-controls-2026-08-01`, may stay in every request on one condition: each model in the route accepts it with the `thinking` type sent. On a model without preserved thinking (the check of replayed blocks against their history) it is a no-op. The response still reports drops from the model check, which decides whether the current model can read a block at all.